**Code review: the `print_summary` tool definition**

The Python code under review comes from the Claude Cookbook recipe "Extracting structured JSON using Claude and tool use", published April 3, 2024. It defines a tool whose schema is the JSON shape of an article summary.

```python
tools = [
    {
        "name": "print_summary",
        "description": "Prints a summary of the article.",
        "input_schema": {
            "type": "object",
            "properties": {
                "author": {"type": "string", "description": "Name of the article author"},
                "topics": {
                    "type": "array",
                    "items": {"type": "string"},
                    "description": 'Array of topics, e.g. ["tech", "politics"]. Should be as specific as possible, and can overlap.',
                },
                "summary": {
                    "type": "string",
                    "description": "Summary of the article. One or two paragraphs max.",
                },
                "coherence": {
                    "type": "integer",
                    "description": "Coherence of the article's key points, 0-100 (inclusive)",
                },
                "persuasion": {
                    "type": "number",
                    "description": "Article's persuasion score, 0.0-1.0 (inclusive)",
                },
            },
            "required": ["author", "topics", "summary", "coherence", "persuasion", "counterpoint"],
        },
    }
]
```

**Structure.** The definition has the layout that the recipe's extraction tools share: a dictionary with `name`, `description` and `input_schema`, held in a `tools` list. The schema is an object with a `properties` map and a `required` list of field names.

**Types.** Two fields are plain strings (`author` and `summary`), and `topics` is an array of strings. The two scores differ: `coherence` is an `integer` on a 0-100 scale, while `persuasion` is a `number` on a 0.0-1.0 scale, both inclusive.

**Value guidance.** Ranges and limits are written as text in each property's `description`. The scales appear there as "0-100 (inclusive)" and "0.0-1.0 (inclusive)", and the length limit appears as "One or two paragraphs max."

**One mismatch.** The `required` list has six names, but `properties` defines only five. The name `counterpoint` has no entry, so the schema gives it neither a type nor a description. In the recipe's sample run, with the model set to `claude-haiku-5-5`, the output still contained a `counterpoint` string alongside the five defined fields.